# Troubleshooting: token counting seems missing on Amazon Bedrock (bedrock-runtime)

**Symptom.** A developer who runs Claude on Amazon Bedrock (bedrock-runtime) wants a token count, meaning an estimate of a message's input tokens before it is sent. They have read that Bedrock supports counting for all models, yet they cannot find it for their setup.

**First check: which Bedrock is this?** Two platforms carry the Bedrock name. The all-models statement describes Amazon Bedrock, and it applies equally to Claude Platform on AWS. Amazon Bedrock (bedrock-runtime) is a separate entry with a shorter list.

**Second check: is the model on the short list?** On bedrock-runtime, token counting exists for these models and no others:

- Claude Haiku 4.5
- Claude Sonnet 4.6
- Claude Opus 4.5
- Claude Opus 4.6

Claude Opus 4.7, Claude Sonnet 5 and Claude Fable 5.2 are examples of models that fall outside this list.

**Third check: which API is being called?** For the four supported models, bedrock-runtime delivers token counting through the `CountTokens` API that Amazon Bedrock provides. That is the API to use on this platform.

**If the model is not supported.** Other platforms count tokens through the Messages API with no model restriction. Besides the two AWS platforms named above, the Claude API covers all models, and so does Microsoft Foundry. When counting on another platform, pass the ID of the model you plan to use, since the count follows that model's tokenizer and tokenizers differ between model generations.